At an electronics retailer, the campaign team wants a banner promoted, the sales team wants an upgrade offered, and the support team wants help articles shown first. The site manager has to decide whose goal wins for any given visitor. Netomi's Agentic Digital Experience product, ADX, is built to make that decision during the visit. According to Netomi President Justin Wexler, as customers explore a brand's site, ADX weighs competing priorities across marketing, commerce, and service and adapts the experience around them. The direction comes from the brand's digital team, which defines what the brand stands for, what it wants to achieve, and the trade-offs it is willing to make. The team gives that direction in Cortex, the Claude-powered interface in ADX Studio, and refines its priorities there over time.